**What's a PAR, and why would I bother with one when signing users in with Claude?**

PAR stands for pushed authorization request. It's the option for keeping the sign-in values, such as `state`, `nonce`, `scope` and the code challenge, out of the browser. Your back end sends those values straight to `auth.claude.com` along with its client assertion, a short-lived JSON Web Token (JWT) from your identity provider. The reply contains a short-lived `request_uri`, and the browser carries only that and your client ID.

A public client has no client assertion and leaves it out. A desktop, CLI or mobile app that starts the sign-in itself for a confidential client puts the values in the URL instead, since the app doesn't hold the assertion. The feature is in beta, and endpoints can change.